Moving the sandbox onto your own infrastructure does not lift the organization-level requirement for running managed agents. Self-hosted sandboxes and Anthropic-managed cloud sandboxes share one condition in Claude Managed Agents: the organization must not have HIPAA readiness enabled. Once that holds, no beta application is involved. What remains is credentials, for the Claude API or for a cloud platform offering Managed Agents, plus a beta header on each request, which is `anthropic-beta: managed-agents-2026-04-01` in raw HTTP unless the feature's documentation page says otherwise.